**Checking my chatbot's replies by hand is eating my week. Can Claude grade them for me, and what would I have to give it?**

Yes, Claude can grade the output of an LLM. A reference answer in the evaluation set of the July 2024 Claude Cookbook guide "Retrieval augmented generation" describes the approach. You give Claude two things: the output to grade and a detailed rubric, which sets out the criteria to judge by. You then have Claude evaluate the output against the rubric criteria and return a simple correct/incorrect judgment.

The guide's own end-to-end evaluation also ends in a binary verdict. In its recorded run, Claude 3.5 Sonnet compared each generated answer with a reference answer and returned `true` or `false`.